The gap inventory step of Anthropic's Claude Code Migration Kit closes with a report and a stop. Claude shows the human the counts, the rows marked UNKNOWN (still contested after review) and the list of conflicts between inventory and rulebook. The report ends with an estimated duration for the next step, the stress test, given in wall-clock and active-attention minutes and derived from the row counts just produced. No implementer starts until the human signs off.